If schema-constrained output or a strict tool call stops with `schema_enforcement_failed`, if `display: "summarized"` text shows up only once its thinking block has closed, and if the check on edited conversation history applies whichever account sends the request, the Claude API is behaving as specified for two models. One of them requires 30-day data retention unless Anthropic authorized zero data retention, and that is Claude Opus 5.6. The other has no retention requirement and is Claude Sonnet 5.6.